An invoicing product has calls to Claude Opus 4.7 scattered over a dozen files, all going through Amazon Bedrock with the ID `anthropic.claude-opus-4-7`. The maintainer's usual upgrade method is a search across the repository followed by an afternoon of hand edits.

Claude Code can take on that migration. The maintainer enters a prompt that starts with `/claude-api` and states the target model:

```text
/claude-api migrate this project to the latest Claude Opus model
```

Claude Code then migrates the project's code to the newer model. When it is used with Claude in Amazon Bedrock, Claude Code should be on its latest version, which `claude update` installs. Access is also worth confirming: on the `bedrock-mantle` endpoint, Claude Opus 4.7 and Claude Opus 4.8 are open to all customers, while criteria for Claude Opus 5 and Claude Opus 5.5 are checked under Amazon Bedrock model access in the AWS console.